A bookkeeper named Omar looks after three small clients, each on different accounting software. None of their ledgers is connected to Claude, and he needs each client's income and expenses in a file that he can upload.

The tax-season-organizer skill, part of Anthropic's small-business plugin, covers this in its CSV fallback, which applies when a connector is unavailable. It lists the menu path for exporting a P&L (profit and loss report) as CSV from each ledger:

- QuickBooks: Reports → Profit & Loss → Export
- Xero: Reports → Profit and Loss → Export
- Zoho Books: Reports → Profit and Loss → Export

Xero and Zoho Books share an identical path, while QuickBooks writes the report name with an ampersand. The P&L matters because the skill's quarterly mode works from total income, total expenses and net profit.